**Eligibility first, or classification first**

Sorting offerings into promptable and non-promptable drives most of the requirements for providing Enterprise Frontier Safeguards (EFS) on Claude to your own customers (end customers). Those requirements were written for EFS, so they aren't the place to begin in every case. The other path opens with a check of which end customers are eligible, and that is the one to follow for zero data retention (ZDR).